"Confirm Required Credentials," step 2 of the Video SDK Windows runbook in the partner-built Zoom plugin (anthropics/knowledge-work-plugins), lists what a Zoom Video SDK integration needs. First are the Video SDK app credentials, the SDK Key and Secret, stored server-side. Second is a session JWT (JSON Web Token) generated by the backend. Third are the session fields `sessionName`, `userName` and role type, all of which should be resolved before the join.